Mei's research pipeline has a lead agent that hands topics to helper agents, and each helper used to split its topic among helpers of its own. After she upgraded a dependency, the second layer of helpers stopped appearing.

The cause is a change of default in the Claude Agent SDK for TypeScript. In version 0.3.217, subagents (agents started by another agent) stopped spawning nested subagents by default, because the depth cap was lowered from 5 to 1. Deeper nesting is still possible through the environment variable `CLAUDE_CODE_MAX_SUBAGENT_SPAWN_DEPTH`. To return to the earlier cap of 5, Mei can set:

```bash
export CLAUDE_CODE_MAX_SUBAGENT_SPAWN_DEPTH=5
```

Without this variable, her pipeline stays at the default depth of 1 on 0.3.217, and its subagents don't start further subagents.